Whether a tool such as `find_standard_statement` is available in the conversation tells Claude if the Learning Commons Knowledge Graph connector, which supplies academic standards, is in place. One Claude for Teachers skill asks for this check in Step 0, its initial routing step, and lets the answer choose the route through Step 2. A missing connector does not block the work, since the skill functions fully either way. This design belongs to `k12-lesson-differentiation`.